Manufacturing and logistics were named as the next industries for a startup whose AI agents run enterprise operations across ERPs, supplier portals, spreadsheets, email and phone calls. That startup is Duvo, which is built entirely on Claude and uses the Claude Agent SDK to orchestrate its agents. At the time of Anthropic's case study about it, the company described its present focus as doubling down on two sectors: retail and consumer packaged goods (CPG).